**Q: If the legal database comes up empty on a final-pay rule, does the termination-review skill just have Claude search the web instead?**

No, not without asking. The `termination-review` skill in Anthropic's employment-legal plugin (claude-for-legal repository) has a rule called "No silent supplement." When the configured legal research tool returns few or no results for a final-pay, PTO, notice or WARN rule, Claude is told to report what it found and stop. It may not fill the gap from web search or model knowledge unprompted.

Claude states how many results the tool returned and offers four options: broaden the query, try a different research tool, search the web with results tagged `[web search — verify]` and checked against a primary source before anyone relies on them, or stop and flag the point for attorney verification. A lawyer decides whether to accept lower-confidence sources.